A speechwriter preparing remarks for a banking conference needs a line from an AI company's leadership on why trust matters, with the right attribution. Daniela Amodei, Co-founder and President at Anthropic, supplied one in the October 21, 2026 announcement of Anthropic's partnership with HCLTech. She said: "AI can only be as useful as it is trustworthy, and we build Claude to give companies the confidence to bring it into their most sensitive and valuable work." She tied the remark to the partner, saying that "HCLTech manages those kinds of systems for banks, hospitals, telecom companies and manufacturers," and that Anthropic was excited to partner with HCLTech as it integrated Claude and Claude Code. The mention of banks makes the quotation relevant to the speechwriter's audience.